A new hire on a wine shop's recommendation bot spots what looks like a typo in the Ruby code and opens a pull request to remove a stray underscore from the argument that carries Claude's standing instructions.

The underscore is intentional. The Anthropic Ruby SDK names its system prompt argument `system_:` rather than `system:`, which avoids shadowing Ruby's `Kernel#system` method. The pull request should be closed and the spelling kept. The argument takes an array of text blocks, which can be written as plain hashes, as in this request to Claude Opus 5.6:

```ruby
message = client.messages.create(
  model: :"claude-opus-5-6",
  max_tokens: 16000,
  system_: [
    { type: "text", text: "You suggest wines from our shop's current list." }
  ],
  messages: [{ role: "user", content: "What goes with mushroom risotto?" }]
)
```